**Elicit: a Claude plugin for scientific literature**

Elicit is a plugin listed on the Claude marketplace at claude.com/marketplace/plugins/elicit. Its one-line description is "Search and analyze scientific papers," and the listing carries an "Add to Claude" link for adding it to Claude.

The plugin is built around a corpus, meaning the body of documents that it can draw on. According to the marketplace listing, that corpus holds over 125 million academic papers.

Three kinds of work can be done against this collection, all of them programmatically. The first is search: relevant literature is found with natural language queries, that is, questions or descriptions written in ordinary words. The second is report creation: Elicit produces structured reports that extract data from papers and synthesize it across them. The third is retrieval of the detailed results of those reports.

The listing names its intended field directly, describing the Elicit server as built for life sciences R&D (research and development) workflows. It claims that the server enables agents to survey evidence rapidly, to compare findings across studies and to surface key data points, without manual literature review. The range of work that the listing says this speeds up runs "from target discovery to systematic evidence assessment."